Weekly emails asking outside counsel for status are handled in Claude for Legal by `/litigation-legal:oc-status`. Issuing, refreshing, releasing or reporting on a legal hold falls to `/litigation-legal:legal-hold`. When a subpoena arrives, its scope, burden, privilege and plan are triaged by `/litigation-legal:subpoena-triage`. All three are part of litigation-legal, a plugin in Anthropic's anthropics/claude-for-legal repository, and a lawyer reviews their drafts before anything is sent or relied on.